**Can I register an organization webhook URL now with an empty event list and pick the events later?**

No. With organization webhooks (beta on the Claude API), a create request that lists no event types returns a `400`, and the error message says what's wrong. Include at least one type in `enabled_events`, as in this Python SDK call:

```python
client = anthropic.Anthropic()

endpoint = client.beta.organization.webhooks.create(
    url="https://example.com/anthropic-webhooks",
    name="Key alerts",
    enabled_events=["external_key.failed", "external_key.recovered"],
)
```

A `400` also comes back when the `url` doesn't meet the rules for endpoint URLs, again with a message explaining the problem, and when your organization has no default workspace, which is where Anthropic stores the endpoints. You can change the event types later with an update, which replaces the whole list.